**Q: A colleague told me new firms get hands-on help from Eve Legal for about the first three months. True?**

Your colleague has it right. According to Anthropic's case study on Eve Legal, an AI-native platform for plaintiff-side law firms that builds on Claude, a dedicated AI outcomes team at Eve guides every new firm through its first 90 days. The case study describes that team as automating 80% of the work the firm previously did manually. The guidance applies to every new firm that joins the platform, and the AI outcomes team is a group dedicated to it.